**The limits of trust: when a sandbox call must move regardless**

Code in a `limited` cloud sandbox of Claude Managed Agents (beta) sometimes calls the Claude API with credentials from an organization other than the session's organization, meaning the one that runs the session. Adding the credential's owner to a trusted organizations list can keep such a call in place. Limits of two kinds narrow that option: some depend on who you are, and others depend on what the call does.

*Limits on the organization.* The list doesn't exist for a session's organization that meets even one of these conditions:

- HIPAA readiness is turned on.
- It is on Claude Platform on AWS.
- It is on Claude Models on Google Cloud (Anthropic managed).
- It belongs to a K-12 school or district.

For these organizations, relocating the calls is the only route.

*Limits on the call.* Two categories leave the sandbox even where trust is available and granted. The first is the set of calls that fail from a `limited` sandbox with a key from any organization. Ownership is irrelevant for them, and so is the fact that a call may still succeed today. The second is any call that triggers a Claude Code routine in another organization. A routine token from a trusted organization continues to count as another organization's key, and every call that uses another organization's key goes on the list to move.

Routine tokens also need care during investigation. You can recognize one by its destination, a `/v1/claude_code/routines/` URL. Sending a trial request to see whether it works is unsafe, because a valid request starts a run.

Where trust does apply, malicious sandbox code can send your data to the trusted organization, so grant it only to organizations you trust with all sandbox contents.